**Q: Every call in my MCP Inspector load test fails with an authorization challenge. I figured it would ask me for the extra permissions when it needed them. What am I missing?**

A load run does not prompt for OAuth step-up, the request for additional scopes beyond what the session already has. If the tool needs scopes that your session lacks, every call fails, and the challenge shows up in the summary's `errorMessages`.

Run one plain `tools/call` of that tool first to grant the scopes, then start the load run:

```bash
mcp-inspector --cli <server> --method tools/call --tool-name search \
  --tool-arg query=mcp

mcp-inspector --cli <server> --method tools/call --tool-name search \
  --tool-arg query=mcp --load --load-requests 1000
```